**Output rate or special rate: pricing Claude's reasoning tokens**

*Which rate do I plug into my spreadsheet for the tokens Claude spends reasoning? And is the summary I get back a second charge?*

Use the model's output token rate. On Claude Platform, thinking (the reasoning Claude does before it answers) carries no price of its own. Every token Claude uses to think is billed as an output token, and that holds whether the response shows the thinking or not. For Claude Opus 5.5, whose output rate is $20 per million tokens in USD, 1,000 thinking tokens cost $0.02, exactly as 1,000 answer tokens would.

The summary isn't a second charge. You pay for the full thinking, and writing the summary of it is free.